SDK/Core, in the code-map template of Anthropic's Playground plugin, is the architecture layer for core libraries and SDK wrappers. The template describes code maps, which are single-file HTML playgrounds that draw a system's components as nodes on an SVG canvas. Its light-theme palette gives every layer a node fill, and for SDK/Core that fill is #f3e8ff, labeled purple-100.